**Change review wants a rollback plan for linking our cloud account to Anthropic for user profiles. What do I write?**

Write that there is no self-service rollback. After you link an AWS account or Google Cloud project, a step needed for user profile programs to work on Amazon Bedrock or Claude Models on Google Cloud (Google managed), you can't unlink it yourself.

List the risk too: linking can end access that Anthropic granted the account or project earlier, and a data retention exemption is one example. The safeguard therefore comes before the change. Find out whether the account or project already has access of its own, and if it does, ask your Anthropic account team before linking. Confirm as well that the target is the organization that creates your user profiles.